**How do I delete my Claude recaps? Do I have to do it on each device?**

Once is enough. Open your monthly recap (Claude's usage summary on the Reflect page in Settings), scroll to the last item on the page, select "Delete stored reflections," and then select "Delete." That action removes the stored recaps of the account you're using, for all periods and on all your devices. It can't be undone, so be sure before you confirm. In some cases, a recap can stay stored for longer after deletion; Anthropic's data retention practices explain more about how long data is kept.